Someone who keeps business data in a Pigment workspace and wants to analyze it from inside Claude can use a connector built for that purpose. The analysis takes place in Claude, so the user does not have to leave it to work with the workspace data. The Claude marketplace lists this connector under the name Pigment.